The Claude API's code execution tool fits work that gains from computation or file handling. Supported models such as `claude-opus-5-6` turn to it for three broad groups of tasks. The first is non-trivial math, meaning large numbers, many steps or results that are sensitive to precision. The second is data work: analysis, file parsing and visualization. The third is executing algorithms or running simulations. Claude then presents its results along with any charts, calculations or analysis it generated.